**Q: How do I tell a self-hosted Managed Agents server which effort levels my added model takes, and what it uses when the agent doesn't pick one?**

Three fields in the model's `models.settings` entry handle this on self-hosted Claude Managed Agents:

- `effort_supported` states whether the model accepts an effort level at all.
- `effort_levels` lists the levels it accepts, chosen from `low`, `medium`, `high`, `xhigh` and `max`.
- `effort_default` is the level for a session whose agent names none, and it must appear in `effort_levels`.

Setting `effort_supported: true` can make the other two mandatory. You need `effort_levels` if the model has no built-in levels, and `effort_default` if it has no built-in default. For a model already in the catalog, omitted fields keep their built-in values.